Consider a service that calls Claude directly for single responses and also drives longer agent sessions, and wants spans from the Anthropic SDK for both. If it connects through the Claude API, both paths are covered with any model. The Messages API and Managed Agents are each marked Available there for SDK tracing, the OpenTelemetry feature in which the SDK emits spans from within your application. The agent's work inside a session is a matter for API tracing.